An engineer at a property management company is building a log viewer for its tenant assistant and must decide which columns to record for each reply from Claude. Both responses in a Claude Messages API tool loop, the one with the function call and the one with the answer, share the same top-level fields:

- `id` identifies the message, such as `msg_014p7gG3wDgGV9EUtLvnow3U`.
- `role` is `"assistant"`.
- `content` is the array of blocks, such as `thinking`, `tool_use` or `text`.
- `model` names the model, such as `claude-opus-5-6`.
- `stop_reason` is `tool_use` or `end_turn` in this loop, though other values exist.
- `usage` holds `input_tokens` and `output_tokens`.

One row layout therefore covers both. In Anthropic's weather example, the first row would show 610 input and 74 output tokens, and the second 720 and 41.